**When the load generator is the bottleneck**

At very high call rates, an MCP Inspector load test can hit the ceiling of its own Node process before the MCP server reaches its limit, so the bottleneck is the Inspector. The remedy in the Inspector's CLI is to share the run among several generator processes while still treating it as one run. The flag for that is `--load-workers`, followed by the number of processes:

```bash
mcp-inspector --cli https://example.com/mcp --method tools/call --tool-name search \
  --tool-arg query=mcp --load --load-concurrency 400 --load-rate 4000 \
  --load-duration 60 --load-workers 4
```